A header named `content_type` or `x_forwarded_for` will not be accepted for delivery to your OpenTelemetry collector through the Claude API. Swapping `-` for `_` doesn't avoid the rule, since the two count as the same for this check. The prefixes `content-`, `proxy-`, `x-forwarded-` and `anthropic-` are reserved, as are names such as `host`, `cookie` and `user-agent`. This reserved-name check applies to the `headers` parameter of `POST /v1/organizations/telemetry_destinations`.